**Our onboarding has several screens, and our framework starts a fresh session on login. Will that cause trouble when people sign up through our Claude connector?**

Both details need care in the signing in with Claude beta. Claude's request, the authorization request that asks your server for access to the person's account, lasts 30 minutes. Sign-up steps for a new account happen inside that window, so keep them short, and show them in the same browser session.

The session reset matters because Claude's request is saved in the browser session. If your server replaces the session when the person logs in, copy the saved request into the new one. You need it at the end, when you redirect to its `redirect_uri` with your authorization code and Claude's `state`.